**Cap options for customers of an Active Linked billing app**

**Active** is the status of a live Linked billing app in the Claude Platform OAuth beta, and it makes the customer's monthly spend cap optional. On the approval page the amount field begins blank and **Continue without a limit** is available. A cap can be removed in the Claude Console, and the amount has no practical maximum.